A catalog search helper for a public library runs on Claude Platform, and its maintainer wants to register a key that the library holds in Azure Key Vault. He opens the Data retention page in the Claude Console, as a colleague suggested, and finds nothing about keys.

What he needs is the **Encryption keys** section, used for customer-managed encryption keys (CMEK). It belongs to the organization view of that page: at the top of the Data retention page is a dropdown menu, and he has to select **Organization** in it.

If the **Encryption keys** section is still absent after that, two explanations remain. Either his role doesn't include it, or CMEK isn't turned on for the organization. In the second case he contacts the library's Anthropic account team, which turns CMEK on.